Dmitri administers a Linux virtual machine for a game studio. He has a rule script ready and wants the proxy service to execute it without being able to rewrite it.

On a VM, Claude Code's self-hosted Agent Proxy takes such a script as its request hook, an executable named `request` that can block or answer requests. Dmitri adds the `SELF_HOSTED_AGENT_PROXY_HOOKS_DIR` variable to the proxy's unit, which is its systemd service file, and points it at a folder such as `/etc/agent-proxy/hooks`. Both the folder and the hook get mode 755 and owner `root:root`:

```sh
sudo install -d -m 755 -o root -g root /etc/agent-proxy/hooks
sudo install -m 755 -o root -g root request /etc/agent-proxy/hooks/request
```

With those settings, the proxy's account can run the hook but not change it. The proxy looks for the hook only at start, so Dmitri restarts the service.